Dynamic workflows, which handle work with many pieces through workflow runs, are on by default on the `multiagent_20261001` type in Claude Managed Agents (beta). The recommended setup leaves them on and uses the coordinating agent's `system` prompt to say which tasks start a run. In the Python SDK:

```python
lead = client.beta.agents.create(
    name="Engineering lead",
    model="claude-opus-5-6",
    system="For a change across many files, start a workflow run that reviews them in parallel.",
    multiagent={"type": "multiagent_20261001",
                "workflows": {"type": "enabled"}},
)
```